App Thinning is the method that the Zoom plugin's SDK Size Optimization guide recommends for limiting the size of iOS apps that use the Zoom SDK. The iOS App Store applies it automatically, delivering to each device only the architecture slice that device needs. No manual configuration is required, and it takes effect when the app is distributed through the App Store. Developers can verify it in Xcode under Window → Organizer → Archives → App Thinning Report.